**Our router sent one turn to an older model, and we trimmed some earlier content on that same request. It returned fine. The following Claude Fable 5.1 turn, where we changed nothing, got a 400. Why there?**

The trim is the likely cause, and it showed up one request late. On the Claude API, preserved thinking skips the prefix check (the test that the conversation before a `thinking` block is unchanged) for blocks that the current model cannot read. Your downgrade hid the edit without undoing it. When the conversation came back to Claude Fable 5.1, the blocks were readable again and the edit surfaced as an ordinary prefix break. With `prefix_mismatch_behavior` in `"error"` mode, that break is a 400; in `"drop_block"` mode, it is reported as `prefix_binding_mismatch`.